**Q: I can give Claude worked examples in a text prompt. How do I do the same thing when the input is a picture?**

Build the examples as alternating turns in the Claude Messages API `messages` list. This is few-shot prompting, which means showing solved cases before the real one. Each example is a `user` turn with an image block and a question, followed by an `assistant` turn whose text block contains the correct answer. The final `user` turn carries the real image and the same question. The Claude Cookbook's vision best-practices notebook (published May 8, 2024) uses this layout with the Python SDK and `claude-opus-5-5`. It cautions that the technique doesn't always work with images, although it is worth trying.

```python
import base64
from anthropic import Anthropic

client = Anthropic()

def ask(image_path):
    with open(image_path, "rb") as image_file:
        data = base64.b64encode(image_file.read()).decode("utf-8")
    return {
        "role": "user",
        "content": [
            {"type": "image", "source": {"type": "base64", "media_type": "image/png", "data": data}},
            {"type": "text", "text": "What speed am I going?"},
        ],
    }

message_list = [
    ask("70.png"),
    {"role": "assistant", "content": [{"type": "text", "text": "You are going 70 miles per hour."}]},
    ask("100.png"),
    {"role": "assistant", "content": [{"type": "text", "text": "You are going 100 miles per hour."}]},
    ask("140.png"),
]
response = client.messages.create(model="claude-opus-5-5", max_tokens=2048, messages=message_list)
```